**Two cost codes on chats and sessions, filtered from code**

Usage tagged with either `CC-4410` or `CC-4411`, chat and session tags included, can be selected with one nested object, because values for the same key combine with OR:

```json
{"claude_apps": {"cost_code": ["CC-4410", "CC-4411"]}}
```

As with project tags, values are case-sensitive and keys aren't. The object ends up in the request URL, which means request logs can show it. In Claude Platform's Usage and Cost Analytics API (beta, header `analytics-usage-cost-2026-08-24`), it goes in the SDK's `tags` parameter (`Tags` in C# and Go, `--tags` in the `ant` CLI), and `claude_apps` is `claudeApps` in Java and PHP or `ClaudeApps` in C# and Go.